Oskar works in corporate development and has a market sizing deck from Claude with a brief overview of rivals. His manager wants much more on each major player, so Oskar has opened dozens of browser tabs with press releases and funding news and is pasting notes into a document.

A follow-up prompt in Claude Cowork, the workspace in Claude that produced the sizing, can research the competitive landscape in detail. Claude pulls together profiles of the key players with their recent moves, positioning and market share estimates. Oskar continues the conversation like this:

```
Create detailed competitor profiles for the top 5 players. Include recent product launches, funding, reported revenue if available, and positioning.
```

The prompt asks for reported revenue only where it is available, and the market share figures in such profiles are estimates.